**Claude in Slack just said it hit "repeated API server errors." Did I lose the report it was building? Do I need to do something?**

Your work isn't lost, and you may not need to do anything. The full Claude Tag message usually reads: "I hit repeated API server errors. I'll retry automatically in about 2 minutes — no need to do anything. Mention me to retry sooner." It means the API serving the session returned errors several times.

With that wording, you can simply wait for the retry. If you'd like it to try sooner, mention Claude in the same thread. Check the ending, though: a version that says "and stopped after retrying. Mention me to continue." does need a mention from you.